**Checklist for debugging 403 `linked_billing_required`?**

This Claude API error belongs to linked billing in Claude Platform OAuth (beta). It means that Anthropic has limited your organization to billing customers, so each request must be one that a customer pays for. Go through three causes in this order:

1. **No customer is billed.** The request has neither `bill_to: "user_profile"` in `billing_policy` nor a customer's access token.
2. **The profile points at your own organization.** A user profile linked to the organization that owns the app works only while the app's status is **Testing**.
3. **The profile has the wrong access type.** Its `access_type` must be `passthrough`.

Requests that send `billing_policy` also need the beta header `user-profiles-billing-2026-10-01`.